Six analysts at an investment research firm have each asked for the same tool to be made available in Claude. Their administrator has agreed and would rather not answer the six of them separately.

One call to the Claude API's beta Organization endpoint for approval covers it:

```
POST /v1/organizations/connector_requests/{directory_connector_id}/approve
```

The analysts' asks belong to the organization's Connector Request for that directory connector, identified in the path by `directory_connector_id`. Approving it has two effects. The connector is enabled for the organization, and every member waiting on it is approved. The administrator should note that the first effect is organization-level: the call enables the connector for the organization as well as clearing the six analysts who were waiting.